An engineer who watches her team's API spending wants to know, while a desktop-automation run is still going, how many tokens each step consumes and whether prompt caching is doing anything.

The macOS agent in Anthropic's computer-use-best-practices quickstart (claude-quickstarts repository) reports this on every turn. After the model's response and the tool result, it prints a dim line in this shape:

```
[usage] in=… cache_read=… out=… | cache_eff=…% | 12.3s
```

The fields `in`, `cache_read` and `out` are the token counts. The `cache_eff` field gives prompt-cache efficiency as a percentage, and the last field is a time in seconds. All of the figures describe that one turn, so she can compare the lines as they arrive and see how token use and cache efficiency change over the run. The line is controlled by the `print_usage` setting, which defaults to `true`.